The head of digital strategy at an insurer has to recommend whether staff should just use off-the-shelf AI tools or get an in-house platform, and he would rather not tie every task to one model.

TELUS faced that decision when generative AI first came to market, according to Anthropic's customer story. Instead of simply adopting publicly available AI tools, the Canadian communications technology company built Fuel iX, its own proprietary generative AI platform, which became the backbone of its AI transformation. Fuel iX was designed with a "choice-first" philosophy. In practice, team members get a secure and flexible environment where they can pick among AI models for different tasks, and Anthropic's Claude models are among the options. The TELUS example shows him a build-it-yourself route in which model choice is part of the design.